**Q: I heard that Roots, Sampling and Logging stop working in MCP in June 2026. Is that the cutoff?**

June 2026 was the expected start of the deprecation, not a shutoff date. SEP-2577, the Model Context Protocol (MCP) proposal created on 2026-04-14, deprecates Roots, Sampling and Logging starting in the specification version that includes the SEP, and it gave June 2026 as the expected timing for that version. The three features then stay fully functional in every specification version released within one year of that version's release. So the clock is tied to specification releases, and the year is counted from the release of the version that includes SEP-2577. SEP-2577 is a historical record, so confirm what applies now in the current MCP specification and its changelog.